# Questions and Answers: Who Sees Claude's Connector Dashboard, and What It Measures

Anthropic announced an observability dashboard on June 8, 2026 for connectors published in Claude's directory. These answers cover access and two groups of its metrics.

**Which plans and roles qualify?**
A person needs Admin or Owner access, and the plan must be Team or Enterprise.

**Can someone who is neither Admin nor Owner be given access?**
On Enterprise, yes. Owners there can delegate access by means of a custom role carrying either the Directory management permission or the Libraries permission.

| Plan | Admin or Owner access | Delegation by custom role |
|---|---|---|
| Team | Qualifies | Not described for this plan |
| Enterprise | Qualifies | Owners can delegate with Directory management or Libraries permission |

**Which numbers show whether a connector is being adopted?**
Owners can follow three of them over time: how many users are active, the total count of tool calls, and the connector's rank in the directory.

**Which numbers show whether something is wrong?**
Health score, error rates and latency are all visible at a glance, and together they support the diagnosis of errors and latency.

**How does an owner find the specific failure?**
The dashboard provides per-tool error breakdowns. These exist to pinpoint what is failing, so an owner who sees a high error rate can check which of the connector's tools is producing it.